**I read that a single named Anthropic role may start removal sessions. Is that right for EFS review files?**

One role is the rule for transcripts; the review role names two. In the trust policy of the review role for an Enterprise Frontier Safeguards (EFS) customer-held S3 bucket, this statement applies:

```yaml
- Sid: OnlyNamedRolesMayRemove
  Effect: Deny
  Principal: {"AWS": "*"}
  Action: sts:AssumeRole
  Condition:
    ArnNotEquals:
      aws:PrincipalArn: ["arn:aws:iam::804820989669:role/anthropic-review-broker-cases", "arn:aws:iam::804820989669:role/anthropic-review-broker-aws"]
    StringEquals:
      sts:SourceIdentity: anthropic-efs-review-removal
```

A request to assume the role with the source identity `anthropic-efs-review-removal` is refused unless it comes from `anthropic-review-broker-cases` or `anthropic-review-broker-aws` in AWS account `804820989669`. Other `anthropic-review-broker-*` roles can't use that identity.